**How to read an organization's effective settings with the Compliance API (cURL)**

The effective settings endpoint of the Claude Compliance API lets you confirm that retention windows, content redaction, single sign-on enforcement, the IP allowlist and session-duration controls agree with your documented baseline. No administrator Console access is needed.

1. Use a Compliance Access Key that has the `read:compliance_org_data` scope. Without that scope the call fails with 403 Forbidden.
2. Put the UUID of a linked organization in the path and send the request:

```bash
curl --fail-with-body -sS \
  "https://api.anthropic.com/v1/compliance/organizations/91012d09-e48b-438e-a489-1bebfd8fa6f9/settings" \
  -H "x-api-key: $ANTHROPIC_COMPLIANCE_ACCESS_KEY" \
  -H "anthropic-version: 2026-10-21"
```

3. Read the four top-level fields: `type` (with the value `effective_organization_settings`), `organization_id`, a `settings` array, and an `api_keys` array.
4. Parse each entry of `settings` by its `type`. Every row has a `name`, a `type` and a `value`, and the type is one of `boolean`, `integer`, `string_list`, `provisioning_mode` or `data_retention`. That label tells you what shape `value` takes.

An abridged `settings` array looks like this:

```json
[
  {
    "name": "data_retention_periods",
    "type": "data_retention",
    "value": {
      "chat": { "type": "fixed", "timescale": "day", "duration": 90 }
    }
  },
  { "name": "content_redaction_enabled", "type": "boolean", "value": true },
  {
    "name": "ip_allowlist_ip_ranges",
    "type": "string_list",
    "value": ["10.0.0.0/8", "203.0.113.0/24"]
  }
]
```

The `organization_id` that comes back is a bare UUID, identical to the `uuid` field in the organizations list. Activity Feed, chat and project records use an `org_`-prefixed form in their field of the same name, so the two are not the same string.